Beekeepers asking a supply shop's advisor about mite treatments wait a long time for the first word, because each Claude API request hauls along old instructions, many tool definitions and a whole product manual.

Giving the model less to read takes three forms. **Trim** the input by removing what the task doesn't use. **Defer** it, with tool search holding back tool definitions and skills holding back instructions until needed. **Make access efficient**, with a tool that returns only the relevant page or fields, or code execution for querying tabular files in a sandbox.

Timing of the rollout matters: these changes edit `system` or `tools`, and altering either mid-conversation can restart the prompt cache, so they are made between conversations. Each can also add a call or tokens elsewhere, which is why an eval, a test set of real customer questions, decides which ones stay.